How many signatures a checkpoint has depends on when the beta Access Transparency transparency log served it. A checkpoint is the signed statement committing to every log entry so far. Before February 5, 2027, the count is one, from the ECDSA key. On and after that date it is two, because the ML-DSA-65 key signs as well. Until the ML-DSA-65 key begins signing, it is absent from the `log_keys` array of `GET /v1/compliance/transparency_log/keys`.